**Type errors reported right after an edit**

When Claude edits a file in Claude Code, type errors and warnings can reach it automatically, so no separate build step is needed to find and fix them. The reports come from a running language server, and the built-in tool that passes them to Claude is the LSP tool. This feedback depends on having a code intelligence plugin installed for your language, and it isn't available in cloud sessions.